**I'm new to this. How does the Claude voice assistant example decide which voice it speaks in, and how can I see my options?**

The Claude Cookbook's Python notebook "Low latency voice assistant with ElevenLabs" asks ElevenLabs for its voices and simply takes the first one. Voices come from `elevenlabs_client.voices.search().voices`, where each has a `name` and a `voice_id`. Models come from `elevenlabs_client.models.list()`, where each has a `name` and a `model_id`. Here `elevenlabs_client` is an `elevenlabs.ElevenLabs` instance:

```python
for model in elevenlabs_client.models.list():
    print(f"{model.name}: {model.model_id}")

voices = elevenlabs_client.voices.search().voices
for voice in voices:
    print(f"{voice.name}: {voice.voice_id}")

selected_voice = voices[0]
VOICE_ID = selected_voice.voice_id
```

`VOICE_ID` is then used for the assistant's spoken responses. In the notebook's sample run, the first voice was Rachel.